On her first day at a logistics firm, Anneke copies a proxy address from a teammate's notes into her environment, leaving off the scheme at the front. Claude Code then shows:

```
The proxy setting (HTTPS_PROXY or ALL_PROXY) is not an http or https URL
```

A proxy is a server that relays a machine's outbound traffic. Claude Code's proxy setting, `HTTPS_PROXY` or `ALL_PROXY`, must be an http or https URL, so Anneke corrects the value to a URL beginning with `http://` or `https://`.

Later a teammate sees a different message, `Timed out connecting through the proxy`. That one is also a proxy configuration issue in Claude Code, so the proxy setup is again the place to look. The first message concerns the form of the value, and the second reports a connection through the proxy that timed out.